A developer who serves end customers through Amazon Bedrock, Vertex AI or Microsoft Foundry can't register those customers on the cloud platform itself. Registration means creating a user profile, the record that lets Claude requests be attributed to one customer, and none of the three platforms offers a call for it. What they lack is the `/v1/user_profiles` set of endpoints, which the Claude API provides.